**Can I use BlackRock Advisor Center in Claude to test a change, or does it only describe the portfolio as it stands?**

You can test changes. The connector's listing says that advisors can compare investment alternatives and evaluate potential changes, and that they can browse model portfolios and construct proposed allocations. Three suggested prompts show this work. To weigh a fund swap, ask "Show me the impact on risk and cost if I replace this fund". For a side-by-side look, ask "Compare this client portfolio against this model portfolio". To locate a model, ask "Find a model portfolio for a moderate-risk income client". The listing adds that BlackRock Advisor Center does not recommend or place trades.